`fto-triage` is a skill included in IP Legal, the intellectual property plugin listed in the Claude marketplace. FTO stands for freedom to operate, and the skill performs freedom-to-operate triage: a structured first look at potentially blocking patents. It is meant for cases where a product, process or feature is being evaluated for blocking patents. The listing makes clear that the result is not an FTO opinion.